**Distance from pixel to pointer in a Claude Code shader**

*`pixel.point - pointer.at` comes out typed as a number. Did I lose the y component?*

Nothing is lost. In a Claude Code mod's shader file, subtracting one position from another subtracts both the x and the y, measured in points. Only the type changes: the result is typed as a plain number. Wrap it in `vec2()` to mark it as a position again before passing it to `length`:

```typescript
const near = smoothstep(200, 0, length(vec2(pixel.point - pointer.at)))
```

`pixel` is the argument of your `picture(pixel => ...)` pass, `pointer` comes from looping over `pointers`, and `smoothstep`, `length` and `vec2` are imports from `claude-code/shader`. This is for `Shader` backdrops in the Desktop app's Code tab, which need Claude Code v2.1.326 or later.